One agent can serve any number of runs in Claude Managed Agents, so the application only needs to remember which agent it made. That means saving the `agent_id` from a single `agents.create()` call and loading it each time. When a new tool or a revised prompt is wanted, the existing agent is updated instead of replaced. If the update changes the agent, a new version results, and a session that must be reproducible pins to the version it needs. The endpoint for such updates is `POST /v1/agents/{id}`.